Keeping `.env` files unreadable while the current directory stays readable is done with `denyRead: ["**/.env"]` next to `allowRead: ["."]`, and `["./secrets"]` works the same way. The denial holds because it is more specific than the allowed region around it. Apart from that case, `allowRead` wins over `denyRead`, which is how a path like `.` is reopened after a broad area like `/Users` has been denied. With no rules at all, everything is readable. Anthropic Sandbox Runtime (`srt`) calls this read behavior the deny-then-allow pattern.